Version 18.0 is the oldest release of iOS that Anthropic's Claude app for iOS devices currently supports, and every later version is supported as well. A user checking whether their device can run Claude for iOS should confirm that it is on iOS 18.0 or a newer version.